**License of the assistant-ui components in the Claude Managed Agents quickstart**

The assistant-ui copy-in components, the third-party frontend files bundled in the assistant-ui × Claude Managed Agents quickstart of anthropics/claude-quickstarts, are distributed under the MIT license. The license text reproduced in the quickstart's `components/NOTICE.md` opens with these lines:

```
MIT License

Copyright (c) 2025 AgentbaseAI Inc.
```

It applies to `components/assistant-ui/`, `components/ui/`, `components/icons/`, `hooks/` and `lib/utils.ts`.